OpusClip's weekly revenue report is a two-step Claude Code process that takes about 15 minutes, according to Anthropic's case study. In step one, a custom Zoom MCP (Model Context Protocol) server that the team built with Claude Code automatically pulls all external call transcripts, and Claude Code spawns parallel subagents that distill each call into a structured summary. In step two, a second session gathers the summaries with data from HubSpot, Linear, and internal call transcripts. It writes an eight-section executive brief with coaching briefs per rep and sections tailored for product, marketing, and GTM (go-to-market).